**Can I tweak the prompt when retrying on a fallback model?**

*After a Claude refusal I'd like to reword the last user message and turn off `thinking`, then send it with the fallback credit token. Allowed?*

Not if you want the credit. The fallback credit beta checks the retry against the refused request: its fields, including render-shaping ones such as `tool_choice` and `thinking`, its messages and its betas. A difference produces:

```text
fallback_credit_token: request body (including render-shaping fields such as tool_choice/thinking) does not match the original refused request
```

You can restore what changed and redeem, or keep your edits and retry without the token. The exception is when the API itself lists fields that must be omitted because the fallback model doesn't accept them.